The help page of a mail provider offers two ports, 465 and 587, without recommending either. A developer at a car-sharing service has to pick one so that warnings about her damage-claim agents reach the team.

For a self-hosted Claude Managed Agents server, 587 is the choice. The server talks to its SMTP server through STARTTLS and no other way, and it refuses to start when `mail.port` is `465`. Since `587` is the default, she can omit `mail.port` from the settings file altogether:

```yaml
mail:
  host: smtp.example.com
  from: cma-server@example.com
  recipients:
    - claims-team@example.com
  username: mailer
```

The matching password goes in the environment as `CMA_MAIL__PASSWORD`. Two conditions apply to the provider: it has to offer STARTTLS with a certificate that her server trusts, and her server has to reach it directly on the port.